**Will my agent's tools keep working once a fallback model takes over?**

*Mix of client tools and MCP tools, streaming, Claude API. Any gotchas?*

They will: under server-side fallback (beta header `server-side-fallback-2026-07-01`), a fallback model can call tools the way the requested model can.

The gotcha is timing. If a refusal lands on a stream while a tool-use block is still open, the API doesn't retry. This covers client tools, server tools and MCP tools alike. You get the refusal back, and the input in that open block can be cut off, so don't assume it's complete. The refusal can still include a token for a retry that you make yourself.

Non-streaming behaves differently: a request without a schema does get retried at that same point.